Rosa is handing a Claude Code plugin over to a new maintainer at her nonprofit. One of its slash commands depends on a script, a set of templates and some settings, and she wants whoever opens that command's file to see where those pieces live.

Among its best practices, the command-development reference in the plugin-dev plugin (anthropics/claude-plugins-official) recommends documenting the plugin's file structure inside the command's Markdown file, using an HTML comment between `<!--` and `-->`:

```markdown
<!--
Plugin structure:
${CLAUDE_PLUGIN_ROOT}/
├── scripts/analyze.js  (analysis script)
├── templates/          (report templates)
└── config/             (configuration files)
-->
```

The layout starts from `${CLAUDE_PLUGIN_ROOT}/`, the environment variable that resolves to the plugin directory's absolute path. Each entry carries a short note on its role. Rosa adds such a comment, listing her own scripts, templates and config directories.